**Missing local session transcripts after re-enabling the Compliance API**

*Hi, I'm new to administering our Claude Enterprise organization. My predecessor had the Compliance API turned off for a month, and I've just switched it on again. Can I get the local session transcripts from that month now?*

Unfortunately not. For Claude Enterprise organizations, the content of local session transcripts isn't captured while Anthropic's Compliance API is off. Switching it on resumes capture from that point forward only, and transcripts that weren't captured can't be recovered later.

To read what is captured from now on, use a Compliance Access Key with the `read:compliance_user_data` scope. That key lists the sessions your users run in Claude apps and agents and retrieves their transcripts. A primary owner or organization owner creates it in claude.ai.